A group of 129 Claude Academy participants was asked to describe what discernment looks like in their own work with Claude. Their answers covered verifying against external material, the barrier posed by missing domain expertise, and habits formed after late-caught errors. The resulting report is titled "Anthropic Education Report: How people check Claude's work".